An admin who wants Claude Tag sessions in Slack to keep up with newer models, without revisiting settings, can have a channel, workspace, or organization start on the newest allowed model in a family and advance once the organization receives a newer one. What any single member can personally use doesn't shape the available choices, which come from the organization's allowed models, Opus and Sonnet models among them. To get the automatic behavior, select a model family option in the scope's **Model** picker.